**Q: Do I have to send the version and beta headers when removing a service account from a workspace? I figured a beta endpoint would insist on them.**

Both are optional on this endpoint. Remove Workspace From Service Account, part of the Claude API's beta organization API, accepts `anthropic-version`, which is a string, and `anthropic-beta`, which is an array of AnthropicBeta values. A request that sets the version header and leaves out the beta header looks like this:

```bash
curl https://api.anthropic.com/v1/organizations/service_accounts/$SERVICE_ACCOUNT_ID/workspaces/$WORKSPACE_ID \
    -X DELETE \
    -H 'anthropic-version: 2026-10-21' \
    -H "Authorization: Bearer $ANTHROPIC_API_KEY"
```

Authentication is the required part. The bearer token must be an OAuth access token with the `org:admin` scope, since Admin API keys are not accepted.